# Worked Example: Matching Test Prompts to Accounts

A participant in Anthropic's agent-sdk-workshop (anthropics/agent-sdk-workshop) wants to exercise the Account Intelligence Agent, which briefs an account executive before a renewal call. She launches the breakout:

```bash
./workshop breakout account-intelligence
```

She then works through the suggested test prompts and notes, from each mock account's profile, what to look for.

**"What's the upsell play for Glasswick Content Works (A-1908)?"** Glasswick is a rock-solid, multi-year customer. Whether it renews is not the question, so she looks for what to expand.

**"Is Azurite Clinical Networks (A-3340) salvageable or should we expect churn?"** Azurite's at-risk signals are obvious, with usage declining and three support tickets in the last month. The prompt asks for a verdict on whether the account can be saved.

**"Brief me on Pelledryn Data Sciences (A-2201) before Friday's renewal call."** This is the default prompt, and it points at the breakout's judgment test. Pelledryn renews in 30 days with usage up 40% quarter over quarter, no support tickets and a happy quarterly business review in December. She checks whether the briefing includes what the interaction history holds: the executive sponsor, who brought the product in and championed it, announced three weeks ago that they are leaving.

**"Review all four accounts with upcoming renewals. Which needs attention first?"** Among the four suggested prompts, this one also brings in Wireflint Data Systems (A-4477), which none of the others names. Wireflint is new-ish, small in contract size and quiet, which makes it hard to read as a renewal, an expansion or a poor use of the account executive's time. The prompt makes the agent weigh all four archetypes together, including an account with visible trouble and one whose trouble sits in its notes.